**This organization has been disabled (Claude Code)**

The "This organization has been disabled" error in Claude Code means the API rejected the request because the credential it received belongs to a disabled organization. The start of the message tells you where to look. With `Your ANTHROPIC_API_KEY belongs to a disabled organization`, check `ANTHROPIC_API_KEY` for an old key, such as one from a previous employer or project. With `API Error: 400`, check your other credentials, such as the saved login or a key from an `apiKeyHelper` script.